A Slack user who has never created a Claude account may still be able to give Claude a task in a channel. If that person belongs to a Slack workspace connected to Claude Tag and no Owner has limited access, the request is allowed, just as it would be for a colleague who does have an account. That is Claude Tag's default for member access: membership in the connected workspace is enough for channels. An Owner who wants a smaller group has to turn on a restriction.